**Worked example: reading a cost-versus-quality table for a Claude API agent**

The Claude Cookbook guide "Cost Optimization on the Claude API" (August 9, 2026) ran each configuration of a claims-adjudication agent twice against 10 claims. The quality bar was the 10/10 scored by the reference row. "Cached" means automatic prompt caching.

| Configuration | Pass (trials 1, 2) | $ per task (trials 1, 2) |
|---|---|---|
| Sonnet, medium effort, cached | 10/10, 10/10 | $0.0500, $0.0494 |
| + explicit system breakpoint | 10/10, 10/10 | $0.0223, $0.0228 |
| + manual behind `read_manual` tool | 9/10, 9/10 | $0.0207, $0.0210 |
| Low-effort Sonnet + Opus advisor | 8/10, 8/10 | $0.0754, $0.0498 |
| Haiku + Opus advisor | 9/10, 7/10 | $0.1266, $0.0952 |
| Haiku subagents + Sonnet deciding | 9/10, 9/10 | $0.0188, $0.0187 |

Filter on quality first. Two rows hold 10/10, and the one with an explicit `cache_control` breakpoint on the system block costs roughly half as much. It was the only added lever to move the interactive loop's frontier at the bar.

The two cheaper rows each lose a claim. Subagent routing compresses the manual into a ruleset, which makes edge cases hard to judge. With `read_manual`, the model sees only the sections that it fetches, and it can decide on a partial reading or exhaust its turns.

In the advisor rows, a cheaper driver model consults Opus through a tool. That recovered some misses, but the driver had to recognize hard cases unaided because no cheap signal gated the consult.

The second trial changed the picture for Haiku with an advisor, from 9/10 to 7/10. The guide recommends multiple trials per lever because ideas that look good in theory can hurt results in practice.